Developers who relied on an API key or a claude.ai login will find that Claude Code stops accepting it as a sign-in after an administrator deploys the settings that point their machines at a Claude apps gateway. Sign-in instructions and the settings push therefore belong in one plan. The push comes after the gateway is serving and uses managed settings, sent by MDM (mobile device management) or written straight into each operating system's `managed-settings.json`. Three settings make it up: `forceLoginMethod`, `forceLoginGatewayUrl`, and `parentSettingsBehavior: "merge"`.